**Pre-mortem exercise for a Claude banking support chatbot**

In a pre-mortem, a team imagines that a launch has already gone badly and works backward to preventable causes. Here are four imagined headlines for a customer service chatbot built on Claude, each with the measure that addresses it.

**"Customers were told the wrong balance."** The imagined design answered balance questions from Retrieval Augmented Generation (RAG), which finds stored text through vector embeddings. That approach falls short for real-time information like account balances and policy details. Tool use is the fit, because it feeds live data into Claude's responses. The same mechanism can look up a customer, retrieve an order's details or cancel an order for them.

**"The bot described a product feature that does not exist."** This is hallucination. Prevent it by tying answers to the material supplied to the chatbot, with citations and fact-checking mechanisms.

**"A customer holds a transcript promising a refund."** Two checks were absent. Responses should be verified against company policies and known facts, and the agent should be kept from making promises or agreements that it has no authorization to make.

**"Nobody noticed before release."** Prompts frequently need rounds of testing and optimization before they are production ready. Readiness should have been determined by a systematic evaluation of the chatbot's performance that combines quantitative methods with qualitative ones. A strong empirical evaluation, built on the success criteria that the team defined, is what lets the prompts be optimized.

Finish the session by assigning an owner to each of the four measures.